**How the support-desk baseline was set up, step by step**

These steps follow the plan of the as-tool example run for the support-desk app in Anthropic's single-agent-loop-kit repository, carried out on 2026-10-09.

**1. Fix the metric.** The run scored task completion on `evals/golden.jsonl`, since the person wanted the existing eval reused. Its 17 tasks at that time went through `app.new_conversation` by way of `evals/run_eval.py`. Grading looked at the backend's action log and at what the customer was told, tags identified each subagent's slice, and t13 to t17 served as break checks.

**2. Check chain coverage.** A chain is a sequence of subagents seen in production.

```
chain_coverage.py --exclude router
```

No chain lacked a task, and there were nine in all.

**3. Note how writes are checked.** Only t13 to t17 set `only_expected_writes`, while t03, t05 and t06 had `forbidden_actions`. For an extra write on t01 to t12, the place to look was `compare.py`'s list of tasks whose writes changed.

**4. Pin the model.** Every variant, meaning every named version of the app, ran on `claude-opus-5` from `KIT_MODEL`, the same model the probe had used.

**5. Estimate from a probe.** The probe was one rep each of t08 and t09.

```
estimate.py probe --tasks 17 --reps 2 --heavy 2
```

This covered 34 conversations and treated t09 and t12, the tasks that give a serial number, as heavy. With just two tasks measured, the plan recorded that caveat beside the estimate.

**6. Run the baseline.**

```
python3 evals/run_eval.py --variant baseline --reps 2
```

The run used commit 0610370 and finished with 0 harness errors. The measured results were later removed from the plan.